The head of a customer support department and a software director sit in the same quarterly review. Both have spent money on Claude in Microsoft Foundry, and the chief financial officer asks each of them to show what the company got in return. A raw spending figure does not answer that.

Anthropic's page for the webinar "Claude in Microsoft Foundry: control the cost, prove the value," scheduled for November 12, 2026, describes measuring ROI, or return on investment, by connecting spend to outcomes. It gives two examples. For API workloads, such as the support department's automated process, the example measure is cost per completed task. For developer teams, the examples are commits and pull requests. The support head can report spend divided by finished tasks, and the software director can set spend against the team's commits and pull requests.